Management quotes in this earnings preview are meant to support the thesis, so they sit inside the executive thesis rather than in a block of their own. Three to four are used, each formatted as a blockquote and credited to the speaker and the earnings call, identified by quarter and fiscal year. A standalone "Key Management Quotes" section is explicitly ruled out. The rule appears as an HTML comment on page 1 of `report-template.md` in the S&P Global plugin's earnings-preview-beta skill.